Claude Haiku 4.5 and Claude Sonnet 4.5 are the only models with context awareness. Throughout a conversation they track how much of the context window remains, a quantity called their "token budget," and manage tasks against that remaining space. Of the pair, Claude Sonnet 4.5 is retired on Anthropic-operated platforms. Partner-operated platforms decide their own retirement schedules, so its status there is a separate matter.